To keep stuck work from hogging machines, Kenji capped session length on his fintech startup's self-hosted Claude Code runners with `--kill-session-after-min`. He then noticed a session still alive several minutes past the cap and suspected the limit was broken.

It's working as designed. The runner, which executes cloud sessions on your own hosts, allows a grace period once a session reaches that limit. It waits for a running turn to finish or for the release to complete, and terminates the session when the wait runs out. `SELF_HOSTED_RUNNER_MAX_LIFETIME_GRACE_MS` sets the wait, and its default is `900000` milliseconds, or 15 minutes.

The setting has no CLI flag. For a five-minute grace, Kenji sets it in the runner's environment:

```bash
export SELF_HOSTED_RUNNER_MAX_LIFETIME_GRACE_MS=300000
```

Self-hosted environments are in public beta on Team and Enterprise plans.